**Claude apps gateway sessions stop renewing silently after a scope change**

Suppose you customized `oidc.scopes` in the `gateway.yaml` file of Claude apps gateway, and since then developers' sessions don't renew silently. Compare your list with the default, `openid profile email offline_access`, and look for what the override dropped. The scope whose absence causes this symptom is `offline_access`. Check that your identity provider supports it, and if so, restore `offline_access` to the list.